# Decision guide: which Foundry direct sign-in to give Claude Office add-in users

Foundry direct connects the Claude add-in for Excel, PowerPoint, Word and Outlook straight to a Microsoft Foundry resource. An admin decides how users authenticate, and three outcomes are possible.

| Admin's choice | What the user does |
| - | - |
| Pre-fill the Azure resource name and API key | Nothing; the add-in connects automatically. |
| Enable keyless sign-in | Uses the Microsoft work account, with no key involved. |
| Do neither | Enters the values from IT and selects Connect. |

**Do you already run Claude Desktop with in-app Foundry sign-in?** Keyless sign-in uses the same Microsoft Entra app registration, the one identified by `inferenceFoundryClientId`. The registration needs the add-in's redirect URI and the Azure Cognitive Services delegated permission `user_impersonation` with admin consent granted. Users also need the Cognitive Services User role on the resource, which grants more than the add-in uses, including listing the resource's API keys, so review it first.

**Are people already connected with the API key?** Switching them to keyless takes three ordered steps. Deploy the updated manifest and wait for it to reach them. Ask them to log out and sign in again, after telling them that logging out deletes saved Claude for Outlook conversations and writing style. Finally, regenerate the key in Azure Portal under Keys and Endpoint, so that a stored copy stops working.

**Whichever option you choose,** a sign-in error calls for the same checks as on Bedrock direct and Vertex AI direct. Confirm that the account belongs to the group assigned to the add-in and, where the organization requires it, that it is assigned to the add-in's enterprise application in Microsoft Entra ID.